"Beta Service" is the status that Claude Platform OAuth holds. The label marks it as prerelease software, which Anthropic provides under two things: the agreement that the developer has with Anthropic, of which the Commercial Terms of Service are one example, and the Service Specific Terms. While the beta lasts, three aspects of the service are open to change: its endpoints, its parameters, and its behavior. Anthropic also cautions that the service might not be suitable for production use, a caution that covers both the Claude sign-in button and the Linked billing button.